**Reaching a service or changing how Claude works**

A records manager asks Luis, a tenant administrator, for two things: Claude should be able to query the search tool their agency runs, and staff should get a shortcut command for drafting summaries. Luis wonders whether these are the same kind of add-on.

Claude for Government treats them differently. A connector gives Claude access to another service, so it fits the search tool. A plugin is a package that changes how Claude works, so it fits the shortcut: plugins can add skills, slash commands and sub-agents. A plugin can also carry hooks, which run automatically at defined points during a session on the member's machine, and it can declare MCP servers of its own. Under **Settings > Config** in the admin portal, Luis adds the connector on the **Connectors** card and the plugin on the **Plugins** card.